**The `--restricted` flag in Claude Code**

`--restricted` is a flag added in version 2.1.248 of Claude Code, Anthropic's agentic coding tool for the terminal. Setting `CLAUDE_CODE_RESTRICTED=1` in the environment does the same thing.

```bash
claude --restricted
```

The flag has four effects. It removes the built-in tools that run commands or code, along with `WebFetch`, unless they are named in `--tools`. It keeps file tools inside the working directory. It refuses the `bypassPermissions` mode. It also ignores user, project and local settings files.